**An error after adding `resumption` to a client that has fallback**

Imagine a Claude SDK client that falls back correctly until you enable the Resumable Messages beta, and then returns an error. Check whether the SDK's fallback middleware is in the path, because it returns an error for requests that enable the feature, and automatic resuming doesn't work with it either. Switch to server-side fallback where it is available. Under automatic resuming, expect the server to fall back on a turn's first request only, and never on the later requests that resume it.